**Can I control which geography serves my agent's model calls in Claude Managed Agents?**

Yes. Set `inference_geo` in the model config object, the object form of the `model` parameter. In Managed Agents (beta) it takes `"us"` or `"global"` and pins the geography that serves the agent's model requests. On agent create, the Python value looks like this:

```python
model = {"id": "claude-opus-5-6", "inference_geo": "us"}
```

The setting isn't limited to the saved agent. It is also applied in a per-session `model` override, which you supply through the `agent_with_overrides` form of the `agent` parameter on session create. That lets you set the geography for a single session.